Prefix check is the term for the test that a Claude Haiku 5.5 thinking block faces when it is sent back to the Messages API. A thinking block carries the model's reasoning, and its prefix is everything sent before it: the `system` prompt, the `tools`, and the earlier messages. The check fails when that content has changed. A failure has two possible outcomes, because it might result in a 400 error and it might not. Code that returns thinking blocks to Claude Haiku 5.5 needs to identify both cases and handle each.